**Our parser reads `content[0]` as the reply text, and it broke on a long chat after we enabled `compact_20260112`. Did the response format change?**

It changes on the requests where compaction triggers. With threshold compaction, a beta feature of the Claude Messages API (`compact-2026-01-12`), the assistant response then starts with a `compaction` block containing the summary. If the request doesn't pause, ordinary blocks such as `text` come after it:

```json
{
  "content": [
    {"type": "compaction", "content": "Summary of the conversation: The user requested help building a web scraper..."},
    {"type": "text", "text": "Based on our conversation so far..."}
  ]
}
```

Select blocks by `type` instead of position. With `pause_after_compaction` set to `true`, the paused response contains only the `compaction` block.